**A tutorial told me to go to Settings → Extensions in Claude Desktop, but I don't see that item. Where do I install a desktop extension?**

The tutorial describes the older Settings layout. If your Claude Desktop app doesn't show that item, open Settings, go to Desktop app and select "Manage" next to Extensions. The two paths are:

- Claude Desktop → Settings → Desktop app → "Manage" next to Extensions
- Claude Desktop → Settings → Extensions (older Settings layout)

A desktop extension connects Claude to tools on your computer and runs locally. It will be available in Claude Desktop and Claude Code, but not in Claude on the web or on mobile.